WIF with Kubernetes, one option of Workload Identity Federation (WIF) for the Claude API, is defined by its target and its credential. The target is the self-managed Kubernetes cluster. The credential is the projected service account token, which is native to the cluster. This differs from the SPIFFE option of WIF, where the credential is a JWT-SVID (a signed JWT carrying a SPIFFE ID) issued by SPIRE or another SPIFFE-conformant issuer.